**Mac export for Claude for M365: does the script get everything?**

No. On macOS, the export script in the `claude-for-msft-365-install` plugin, which you run with `/claude-for-msft-365-install:export-data`, skips `claude-mail-style` and `claude-chat-history-second`.

To keep those two, close Office and also copy each app's storage folder by hand. For Outlook, that folder is:

```
~/Library/Containers/com.microsoft.Outlook/Data/Library/WebKit/WebsiteData
```

Do this in addition to the scripted export, and do it before the Mac is rebuilt, reimaged or given to someone else. Store the copies off the device, outside the user's profile, and treat them as a secret.